# Decision Guide: Three Failures in an Android Meeting SDK Integration

The Zoom plugin for Claude, a partner-built plugin in anthropics/knowledge-work-plugins, ships a preflight runbook for the Zoom Meeting SDK on Android. Its fast decision tree maps three symptoms to likely causes. Find the symptom, then check the causes it points to.

**Are you seeing 401 or signature errors?** The runbook points to three suspects: the claims in the backend signature, time skew (a disagreement between clocks), or a mismatch in the app credentials. Two items from the runbook's credentials list matter here. One is the Meeting SDK signature/JWT, which the backend generates. The other is the pair of Meeting SDK app credentials, the Client ID and Secret.

**Does the UI load while the join fails?** In that case look for a wrong role, a wrong ZAK, a wrong password field, or invalid meeting data. The remaining credentials on the runbook's list apply to this branch: the meeting identifiers `meetingNumber` and password, and the ZAK, which is required for host start flows when needed.

**Do events behave randomly?** The runbook attributes this to event listeners, either attached multiple times or detached too early.

Read side by side, the first two branches split the required credentials between them. A 401 sends you to the signature and app credentials, while a loaded interface that cannot join sends you to the role, the ZAK and the meeting's own data. The third branch concerns how the app manages its listeners.